At Priya's company, managed settings let Claude Code sessions receive messages from other sessions. In one repository she is running a long migration and wants none of those messages, but she assumes the administrator's choice can't be tightened.

It can. The `crossSessionInbound` key, which decides whether Claude Code accepts, holds, or refuses incoming messages such as a `SendMessage` from another session, is valid in user, project, local, and managed settings. A project's files are allowed to block more messages than the managed, `--settings`, or user value blocks. They can never block fewer. A stricter value in `.claude/settings.local.json` applies even over managed settings and the `--settings` flag, so Priya writes this there:

```json
{
  "crossSessionInbound": "refuse"
}
```

The reverse fails: if managed settings said `refuse`, a project file could not open things up.